**Q: Our harness counts tool calls and demands a status message on every third one. Keep or remove that when we go from Claude Opus 4.6 to Claude Opus 5.6?**

Replace it. Claude Opus 5.6 writes its own progress updates during long agentic tasks, so drop the fixed schedule and prompt the model for progress updates instead.

This advice covers any harness that forces status messages on a schedule, with "after every three tool calls" being one example. It applies to agents migrating from Claude Opus 4.6, 4.5 or 4.1. A clean test run won't flag the old rule, because this is one of the changes that can affect an application even when every request succeeds.